**Worked example: reading Unwrap's tool list before planning a roadmap**

A product manager needs to draft a roadmap and a PRD, or product requirements document, and wants both to rest on what customers have said. In the Claude marketplace she finds Unwrap, a plugin for searching and analyzing customer feedback. Its listing says that users can build data-backed roadmaps, PRDs and more from their customers' feedback, which matches her goal. Because the page names the tools without describing them one by one, she sorts them by name.

She starts with the names that refer to feedback entries or data, and finds four: `query_feedback_data`, `sample_feedback_entries`, `classify_feedback_entries` and `analyze_entry_text`.

Her next pass collects everything that mentions groups. That gives her `search_groups` and `search_actionable_groups`, then `get_group_insights_playbook`, and finally a trio built on the same phrase: `prepare_group_build`, `confirm_group_build` and `get_group_build_status`.

Six further names fall neatly into pairs. For focus areas, Unwrap lists `find_focus_areas` and `review_focus_area`. Documentation is covered by the names `search_documentation` and `read_documentation_article`. The last pair, `query_support_iq` and `query_manual_qa`, shares a prefix with `query_feedback_data` from her first set.

At this point she has sixteen tool names in her notes: four for entries and data, six for groups, and six in pairs. Next to them she records the listing's stated purpose, that customer feedback can feed roadmaps and PRDs, and marks it as the claim made on Unwrap's marketplace page.